**Q: NPI Registry Connector for Claude: three tools, correct? One each for lookup, search and validate?**

Correct. The NPI Registry Connector, listed in the Claude marketplace as "NPI Registry", provides three tools, and their exact names are:

- `npi_lookup`
- `npi_search`
- `npi_validate`

All three names begin with the prefix `npi_`, which matches the abbreviation NPI, for National Provider Identifier. The connector that supplies these tools gives Claude access to the US National Provider Identifier (NPI) Registry, which the marketplace listing says contains information about all HIPAA-covered healthcare providers in the United States.